Restarting Claude in Slack before fixing a blocked message brings the same content into the new session, which rereads whatever is still posted. The user should clean up first: edit the message that the AI security server denied, or delete it when it's a reply. Only then comes the restart, posted by itself in the thread or at the channel's top level, wherever Claude had been answering. For Claude Tag under Inference hooks (Claude Enterprise), that restart message is `@Claude !restart`.